**Pre-launch checklist: generating product descriptions with Claude batches**

Run through these items before moving a catalog-writing job onto the Message Batches API, which processes many Messages API requests asynchronously at a 50 percent discount on standard API prices.

1. **Is each unit of work a Messages API request?** Batch processing serves the Messages API, with all models. It is not available for Managed Agents, so a description writer built on Managed Agents cannot be submitted as a batch.

2. **Is the platform covered?** Three are: the Claude API, Claude Platform on AWS, and Claude Models on Google Cloud (Anthropic managed). Each of them offers batch processing for Messages API requests with all models, so a catalog team on the AWS or Google Cloud offering has the same option as a team on the Claude API.

3. **Has the model been chosen on its merits?** Batch processing is available on every Claude model. Pick the one whose descriptions read best for the price, since batching itself rules none of them out.

4. **Do the requests open with the same text?** A brand style guide or a set of formatting rules repeated at the start of every request is a shared prompt prefix. Prompt caching works with the Message Batches API, and caching that prefix lowers cost and latency. Treat the hits as best-effort, because batch requests can run concurrently and in any order.

5. **Does the catalog fit in one batch?** A batch holds at most 100,000 requests or 256 MB, whichever limit arrives first. Split larger catalogs.

6. **Can results be matched to products?** Give every request a unique, meaningful `custom_id`, because result order is not guaranteed.

7. **Has one request been tried alone?** A dry run of a single request shape on the Messages API catches validation errors early.